A missing Claude Approvals value in the Compliance API feed (`GET /v1/compliance/activities`) has two possible meanings. Nothing may be saved, in which case a repository follows its GitHub organization's value and is not thereby turned off. Or the setting was off on both sides of the change. These two cases explain the absence of the after-change field, `approvals_enabled`, and of the before-change field, `previous_approvals_enabled`, on a `claude_code_review_repository_updated` activity for Claude Code Review.